Lena, a QA tester, finds that some events from a built-in Claude Code plugin never arrived after a test session. She needs to know whether they were retried or lost, and where to check.

Claude Code's `telemetry` mod sends analytics rows in batches to the event-logging ingest, and it has a short rule for failures. If the ingest refuses a batch with a server error, a timeout or a rate limit, the mod tries that batch once more. If the ingest still refuses, the batch is dropped. A session with no first-party credential also drops its batch.

Every outcome is written as one line in the debug log, which the mod reaches through `ui.log`. That line is where Lena can see what became of each batch in her session.